# How to Run a Page-Building Task with Ploy in Claude

Ploy is an AI marketing platform offered as a Claude marketplace plugin. According to its listing, people use it in Claude to build and improve a site, grow traffic and convert more visitors into customers. The steps below follow the workflow that the listing describes.

1. **Connect a Ploy account.** This is the required first step.
2. **Start a task in the conversation.** For page work, the listing says Ploy can build and update pages that match your brand. It can also create personalized landing pages for campaigns and for target accounts.
3. **Check progress.** You follow the task from the same Claude conversation in which you started it.
4. **Give feedback.** Comments for Ploy go directly into that conversation.
5. **Review the results.** The listing places review ahead of publishing.
6. **Publish when you are ready.** What you publish may be a site update or a growth workflow, and the timing is your decision.

## Tools that come with the plugin

The Ploy plugin lists a set of tools in Claude. Thirteen of them are shown here, and the plugin has others whose names refer to sites, visitors, forms, artifacts and documents:

```
ploy_start      ploy_stop       ploy_send
ploy_answer     ploy_questions  ploy_read
ploy_mark_read  ploy_get        ploy_list
ploy_update     ploy_delete     ploy_recover
ploy_upload
```

The marketplace listing gives these tools by name only.